Two friends who both manage IT compare notes. At Noor's design studio, Claude already fetches emailed login codes for staff to approve, although she never enabled anything. At Ben's insurance brokerage, the same request goes nowhere.

Their plans explain the gap. The **One-time sign-in codes** setting, which lets Claude find a sign-in code in a user's connected apps and offer it for approval, starts on for Team plans such as Noor's and starts off for Enterprise plans such as Ben's. The Enterprise default has an end date: on January 19, 2027, the setting turns on by default wherever the feature is available, unless an owner has chosen to keep it off. It isn't available in some organizations, including those that have enabled HIPAA, zero data retention, or customer-managed encryption keys. Ben can find the setting in **Organization settings > Capabilities**.